Whenever Claude Code's first fix misses, Viktor, a junior developer, quits the session, spends ten minutes composing a longer prompt, and begins again. Each new session starts with a fresh context window, without the earlier conversation history.

Claude Code is conversational, so he can start with what he wants and refine from there. An opening request can be short:

```text
Fix the login bug
```

Claude investigates and tries something. If the attempt isn't right, Viktor stays in the same conversation and sends a correction:

```text
That's not quite right. The issue is in the session handling.
```

Claude then adjusts its approach. Iterating this way replaces starting over, and it spares him from trying to predict every detail in his first message.